Before lunch, Beatriz glimpsed a box in her terminal asking about a note from her test-runner session. When she came back, the box had closed and Claude knew nothing of the note.

That was Claude Code's approval dialog for cross-session messages, the texts Claude sends between your sessions. It opens in an interactive terminal session when the inbound default, used when no `crossSessionInbound` value applies, holds a message. The dialog shows the sender and a preview. **Approve** delivers that one message to Claude. **Deny**, or dismissing the dialog, drops it.

If the dialog stays unanswered past the `dialogExpiry` deadline, which defaults to five minutes, Claude Code closes it and drops the message. That is what happened over lunch, so Beatriz asks the test-runner session to send its note again. A background session with no terminal attached keeps the dialog open longer.